**Where an attached store appears inside a self-hosted sandbox**

When an agent in a self-hosted sandbox needs to read and edit stored memory, the content has to be present in the sandbox and the edits have to return to their origin. Claude Managed Agents covered both directions from August 19, 2026. A worker from the Go, Python, or TypeScript SDK placed a copy of each attached memory store in the sandbox and carried the agent's modifications back. The setting that determined where the copy landed was the store's `mount_path`.